**Q: We'd like Claude Desktop users to pick their work account from the operating system's Microsoft account dialog when connecting to Microsoft Foundry. What does the app registration need for that?**

That is the broker sign-in flow of Claude Desktop on 3P (third-party) with Microsoft Foundry, which uses the OS identity broker. Select it by setting `inferenceFoundryAuthFlow` to `broker`. Under **Authentication** on the Entra ID app registration, make two changes:

- Enable **Allow public client flows**.
- Add the platform's broker redirect URI under **Mobile and desktop applications**.

Like the device-code and browser flows, the broker flow also needs the **Azure Cognitive Services** delegated permission **user_impersonation**. Each device must meet the broker's platform requirements as well.